A science writer at a biotech reads an AI-drafted analysis report and worries that one confident sentence may have nothing behind it. Claude Science includes a check aimed at this: the background reviewer.

The reviewer is a separate agent from the primary agent that does the analysis. While the primary agent works, the reviewer reads the session's transcript and flags any claim it cannot trace to evidence. Its findings surface inline, at the suspect sentence itself, and the agent fixes them before finishing.

Nobody has to switch it on, because the reviewer runs every session by default. It can also be triggered manually at any point, so if she wants a check partway through a session, she can start one without waiting for the work to end.